`param.SetJSON(b, &params)` completes the lossless restore of a `MessageNewParams` value in the Anthropic Go SDK (v1.20.0 or later). First, `UnmarshalJSON` fills the fields from the stored bytes so your code can read them. Then `SetJSON` attaches those same bytes, and marshaling returns the stored JSON rather than the fields. A value that is itself a union must skip `UnmarshalJSON`.

```go
var params anthropic.MessageNewParams
if err := params.UnmarshalJSON(b); err != nil {
	panic(err)
}
param.SetJSON(b, &params)

b2, _ := json.Marshal(params) // same JSON as b
```